The team behind a code-review bot runs the agent's tools on its own build machines. One engineer has started writing a loop by hand that fetches the agent's skills, executes each tool call and sends the output back, and the loop keeps growing.

The SDKs for Claude Managed Agents (beta) already contain that logic for self-hosted sandboxes. When a `session.status_run_started` webhook arrives, the handler drains the work queue and passes every work item it claims to a single method. That method downloads skills, runs the tool calls, posts the results back, and returns.

Its name follows each language's convention: `handle_item()` in Python, `handleItem()` in TypeScript and `HandleItem()` in Go. The engineer's own code then covers receiving and verifying the webhook, claiming items and shutting down cleanly, and the SDK method does the work of each item.